The `limits` group in the settings file of a self-hosted Claude Managed Agents server holds four timeouts. `limits.model_call_timeout` (default `20m`) and `limits.stream_idle_timeout` (default `5m`) both concern calls to the model. `limits.mcp_call_timeout` (default `4m`) covers a single call to an MCP tool. `limits.event_stream_idle_timeout` (default `10m`) concerns the event stream that a client has open. After changing any of them in the YAML file, restart the servers and confirm that they came up.